**Defining success before Claude Code builds a feature**

To fix what success means before any feature is built, a developer can have Claude Code write comprehensive tests as the opening move. For a user authentication system, those tests would cover authentication flows, edge cases, error handling and security requirements. They replace a bare request such as "build a user authentication system." Anthropic's agentic coding guide gives this advice as part of test-driven development, under the label "Start with test specifications."